Getting the lesson 5 evaluation running in Anthropic's prompt evaluations course takes two steps, in a fixed order. First, set an environment variable named ANTHROPIC_API_KEY. Second, start the evaluation with this command:

```
promptfoo eval
```

These instructions come from the README in prompt_evaluations/05_prompt_foo_code_graded_animals, a folder in the anthropics/courses repository on GitHub. That folder holds the fifth of the course's nine lessons, titled "Promptfoo for evals: an introduction".